**Flashcards: Claude 5-series models, platforms and Managed Agents**

These cards cover thinking, the Claude Platform feature that lets Claude reason through a problem before answering.

**Front:** Which Claude Opus 5-series IDs support thinking?
**Back:** `claude-opus-5-6`, `claude-opus-5-5` and `claude-opus-5`.

**Front:** Which Sonnet and Haiku IDs in the 5 series support it?
**Back:** `claude-sonnet-5-6`, `claude-sonnet-5-5`, `claude-sonnet-5` and `claude-haiku-5-5`.

**Front:** Name the Fable models with thinking.
**Back:** `claude-fable-5-2`, `claude-fable-5-1` and `claude-fable-5`.

**Front:** Name the Mythos models with thinking.
**Back:** `claude-mythos-5-2`, `claude-mythos-5-1` and `claude-mythos-5`, plus `claude-mythos-preview`.

**Front:** On which AWS offerings is thinking stable?
**Back:** Amazon Bedrock, Amazon Bedrock (bedrock-runtime) and Claude Platform on AWS.

**Front:** Where else is it stable?
**Back:** The Claude API, Microsoft Foundry, and both forms of Claude Models on Google Cloud (Google managed and Anthropic managed).

**Front:** What is the zero data retention (ZDR) status of thinking?
**Back:** Eligible. Restrictions apply to Covered Models.

**Front:** What do you put in the `thinking` field of a Managed Agents agent definition?
**Back:** Nothing, because the definition has no such field.

**Front:** Who configures thinking for a Managed Agents agent, and can it be off?
**Back:** Managed Agents sets the configuration, and thinking is always on.